**Can a web search domain entry include a path, or just a hostname?**

*I assumed Claude's domain filters took hostnames only, but I'd like to name our blog's path.*

Paths are allowed. In the web search tool of the Claude Messages API, each entry in `allowed_domains` or `blocked_domains` is a bare domain, optionally followed by a path. Both `example.com` and `example.com/blog` are valid forms.

What you leave off is the scheme, so write `example.com/blog` and not `https://example.com/blog`:

```json
{
  "type": "web_search_20250305",
  "name": "web_search",
  "allowed_domains": ["example.com/blog"]
}
```

The format is the same for both lists. Use only one of them in a request, since sending both returns a 400 error.